**Wording that tells Claude to study code instead of executing it**

To have Claude read a bundled script for its logic, an Agent Skill author phrases the instruction as a pointer: "See `analyze_form.py` for the extraction algorithm". To have the script executed, the author writes a command: "Run `analyze_form.py` to extract fields". The file is identical in both lines, so the phrasing carries the difference. Choosing that phrasing deliberately is what Skill authoring guidance means by making execution intent clear.